**Where to post a follow-up for Claude in Slack**

When you want to correct, extend or ask about work that Claude is already doing, reply in the thread where that task lives. Claude has the background there, because everything said so far in the thread goes along with each new reply. A different thread would not be running on that same conversation. The mechanism in Claude Tag is the session, and every thread has a separate one.